**Three branches for a failed Claude API call in Go**

A Go handler often needs separate paths for one chosen status, for the remaining error responses and for failures with no error response. The last group covers failed connections, client timeouts and streams whose connection drops, and it appears as any other non-`nil` `err`. The first two groups share the SDK's only error type, `*anthropic.Error`, and differ by its `StatusCode` field.

```go
var apierr *anthropic.Error
if errors.As(err, &apierr) {
    if apierr.StatusCode == http.StatusTooManyRequests {
        // one status
    } else {
        // any other error response
    }
} else if err != nil {
    // connection failure, timeout or mid-stream drop
}
```